**I keep seeing strings like `compact-2026-09-04` in Claude examples. What are they for, in plain terms?**

That string is a beta header. On Claude Platform, beta headers give you access to experimental features and new model capabilities before they become part of the standard API. This one is required for keep-tail compaction, where older turns are summarized and recent turns are sent back word for word. The Python SDK takes it in the `betas` list of a beta Messages call:

```python
response = client.beta.messages.create(
    model="claude-opus-5-6",
    max_tokens=8192,
    betas=["compact-2026-09-04"],
    messages=history,
)
```

In this example, `client` is `anthropic.Anthropic()` and `history` is your message list. On Amazon Bedrock (bedrock-runtime), the beta is sent in the InvokeModel request body.